Noor cleans offices on monthly contracts and is tired of rebuilding the same bill at the start of every month. One client has also just cancelled, so a repeating bill needs to end, and she isn't sure which repeating bills she already has.

All three needs fall under the set-recurring-invoices skill in MakeBox's Invoices & Payments for GoHighLevel plugin for Claude. The skill sets up an invoice that GoHighLevel sends by itself every week, month or year. It also lists the recurring invoices that exist, and it stops one. Each of these happens after approval. Its description points it at requests using words like recurring or repeating. Noor can have Claude list her recurring invoices, stop the one for the cancelled client, and set up a monthly invoice for a current one, approving each step.